**An Anthropic SDK for agents that do more than write code**

Developers who want to build AI agents for work beyond coding may come across older material about a "Claude Code SDK" and wonder whether it fits. That product was renamed to reflect exactly this wider scope, and it is now the Claude Agent SDK. The two names refer to the same line of TypeScript and Python SDKs, with "Claude Code SDK" as the old name and "Claude Agent SDK" as the one in use now.